**Code review: a cost tracker for the TypeScript Agent SDK**

The pull request adds cost tracking to a streaming-input session. The handler below receives each `SDKResultMessage`, the result message that Claude Code writes.

```typescript
let spend = 0;
function onResult(message: SDKResultMessage) {
  spend += message.total_cost_usd;
  if (message.num_turns === 0) console.error("broken result");
}
```

**Comment 1: the sum overcounts.** In streaming-input sessions, the per-model totals in `modelUsage` accumulate across turns. `total_cost_usd` covers the same calls and resets at the same points, so adding it up counts earlier turns again. Keep the latest value. A call that resumes a session also includes, in both fields, the totals restored from that session's earlier calls.

**Comment 2: label the number.** `total_cost_usd` is an estimated cost in USD. The UI should not present it as a billing statement.

**Comment 3: `num_turns: 0` can be normal.** When several background-task completions are queued together, Claude Code can answer them in one turn. Every completion still gets its own result with `origin: { kind: "task-notification" }`. All but the last are empty, have `num_turns: 0` and arrive in order, and the last result carries the turn that answers the whole group.

**Comment 4: detect loss with `result_index`.** From Agent SDK v0.3.268, success and error results alike carry their place in the run's delivery order, counted from 0 across every result the process writes. A failed write still uses up its number, so a gap means a result was lost.

```typescript
let estimatedSpend = 0;
let expectedIndex = 0;
function onResult(message: SDKResultMessage) {
  estimatedSpend = message.total_cost_usd;
  if (message.result_index !== undefined) {
    if (message.result_index > expectedIndex) console.error("result lost");
    expectedIndex = message.result_index + 1;
  }
}
```